**How an Agent SDK run finishes and reports its cost**

A response from Claude that contains no tool calls is what ends the loop in the Claude Agent SDK. Two messages then reach the application in order. The first is a last `AssistantMessage` with Claude's text. The second gathers the final text, the token usage, the cost and the session ID in one place. Python or TypeScript code that needs those values reads them from that second message, the `ResultMessage`.